# Practice problems: Claude's thinking prefix check

These exercises cover Claude API models with preserved thinking, for example `claude-haiku-5-5`. The prefix check rejects a thinking block whose preceding content changed, and the setting `thinking.block_binding.prefix_mismatch_behavior` requires the beta header `thinking-binding-controls-2026-08-01`.

**Problem 1.** A new test has passed on every run so far. What should its author do before relying on it?

*Answer.* Watch it fail. Using the application's own code, run a session in which Claude thinks, and introduce a change intentionally. Sending `"drop_block"` here makes the response enumerate each invalid block instead of halting at the first one.

**Problem 2.** A framework deletes all thinking before each request. Its test shows no error and no `prefix_binding_mismatch` entry. What was proven?

*Answer.* Nothing. The same holds for a session without thinking blocks, for a model without preserved thinking, and for requests lacking the beta header when the model might let failing blocks through silently. Even a sound clean run speaks only for the blocks checked in the sessions that were run.

**Problem 3.** For one history, the "bound to a different conversation" error gives a lower position than the `path` in `input_transformations`. Why?

*Answer.* The history has a `role: "system"` message or consecutive messages from one role. The error folds such a message into the previous one, so its number can fall below the array index, while `path` counts messages individually. A manual fix on such a history removes every `thinking` and `redacted_thinking` block.

**Problem 4.** An error ends right after "Invalid `signature` in `thinking` block". Will `"drop_block"` fix it?

*Answer.* It might not. The message doesn't say the block is bound to a different conversation, so it is another error. Messages that say "cannot be modified", or that concern `budget_tokens`, `temperature` or a prefilled reply, belong in the same lookalike group.